Late on a Friday, a build engineer at a language school cannot get the company's video wrapper project to build. One attempt fails at link time, and another fails while compiling a public class.

The common wrapper errors table in the Zoom plugin's Video SDK Windows guide (Anthropic's knowledge-work-plugins repository) lists two such messages for C++/CLI wrappers, the projects that let C# call native C++.

`LNK2020: unresolved token` is a linker error. According to the guide, the cause is a missing native .lib, and the fix is to add it under Linker → Input → Additional Dependencies.

`C3767: candidate function not accessible` is a compiler error. The guide attributes it to exposing native types in the public API. The fix is to use `void*` or to wrap the type in a managed class, which matches the guide's advice to keep `void*` in `.h` headers.